Three kinds of control are available over the skills an MCP server delivers to Claude Code: blocking them, being prompted whenever Claude loads one, and letting them load with no prompt. Each is set with a permission rule placed in `deny`, `ask`, or `allow`. For a server called `docs`, the pattern that matches all of its skills is:

```text
Skill(mcp__docs__*)
```

This server-wide pattern needs Claude Code v2.1.331 or later. Terminal users create the rule through the `/permissions` command.